One command, two connections: `terraform apply` authenticates for its plan step and then again for its apply step. In a GitHub Actions job using Workload Identity Federation with the Anthropic Terraform provider, the second connection can't present the same identity token, because by default the Claude API takes such a token just once. It needs an access token kept from earlier. The federation environment variables lead to a failed apply here, so configure a federation profile, which saves that access token.